`thinking.between_tools.display: Extra inputs are not permitted` is all that the on-call engineer for a library catalog agent finds in the alert. The agent runs on Claude Sonnet 5.5, and a colleague recently changed it to skip reasoning before it responds.

This Claude API 400 `invalid_request_error` follows a fixed pattern:

```text
thinking.{type}.{field}: Extra inputs are not permitted
```

The path reads as a diagnosis. Its middle part is the thinking type that the request sent, here `between_tools`, which is how Claude Sonnet 5.5 turns thinking off. Its last part is the unwanted field, here `display`. The same error appears for `budget_tokens` and `block_binding`, and for the `"disabled"` type.

The engineer deletes the named field, checks for the other two, and sends `type` alone at `high` effort or lower:

```json
{
  "model": "claude-sonnet-5-5",
  "thinking": {"type": "between_tools"}
}
```